Job seekers using a cover-letter tool see two drafts from Claude and click the better one. Watching the votes accumulate, the developer wonders whether comparisons like these resemble how assistants learn what people want.

They resemble the feedback in reinforcement learning from human feedback (RLHF), a technique for training a pretrained language model to behave in ways consistent with human preferences. Humans rank a set of two or more example texts, and the reinforcement learning process encourages the model to prefer outputs similar to the higher-ranked ones. This can help a model follow instructions more effectively or act more like a chatbot. Claude has been trained using RLHF.

Further training on the tool's own data is another matter. The Claude API does not currently offer fine-tuning, meaning additional training of a pretrained model; a developer interested in exploring it should ask their Anthropic contact.